One subagent in a multiagent Claude Managed Agents session appears to be heading the wrong way, and the developer wants to look in on it and step in. The developer can list the session's threads, stream the one where that agent works, and interrupt it. Archiving is the fourth supported action. The objects that these four operations act on are session threads, the threads in which the agents of a multiagent session do their work.